On release day, an engineer has to choose between shipping a Claude app with its new tool or holding the change back. If the graded test results in front of them are solid enough to base that choice on, the eval that produced them has met its bar. The `/claude-api build-eval` command of the `claude-api` skill aims at exactly this level: an eval, made of inputs, a runner and grading, that could be used to make deploy decisions.